**Q: I assumed every MCP client has to re-authorize when it gets a scope error. Ours is a backend job with no user behind it. Does that apply to us too?**

No, a client like yours has a choice. Version 2026-07-28 of the Model Context Protocol (MCP) authorization specification, which applies to HTTP-based transports, separates clients by whom they act for. A client acting on its own behalf, known as a `client_credentials` client, MAY attempt step-up authorization or MAY abort the request immediately. Step-up authorization means requesting a new access token with an increased set of scopes.

The expectation is stronger for clients acting on behalf of a user: they SHOULD attempt the step-up flow after a scope-related error. If your job authenticates as itself through `client_credentials`, stopping at once and trying step-up are both conforming behaviors.